The saas-msa-review skill in Anthropic's claude-for-legal repository assigns every SaaS-specific finding a dual severity, meaning a rating on two separate axes. The legal risk axis runs 🔴 Critical, 🟠 High, 🟡 Medium and 🟢 Low. The business friction axis runs 🔴 Blocks deals, 🟠 Slows deals, 🟡 Confuses customers and 🟢 Invisible. Both ratings appear on each finding in the review of a SaaS or subscription agreement.